**Decision guide: does Workload Identity Federation fit a Claude API setup?**

Workload Identity Federation (WIF) is an Anthropic feature for authenticating to the Claude API without static keys. Where a workload would have held a long-lived API key, WIF uses short-lived tokens drawn from the user's own identity provider. Four questions show whether it matches a given setup.

**Is the account an API account?** Anthropic's changelog gives API as the account type for WIF.

**Which identity provider is already running?** The tokens come from the user's own provider, so that provider matters. According to Anthropic, Okta, Microsoft Entra ID, SPIFFE, Kubernetes, GitHub Actions, Google Cloud and AWS IAM all work with WIF. A team running on Kubernetes is on that list, and so is a team using AWS IAM.

**Which endpoints and tools need access?** Endpoint choice does not narrow the decision, because every Claude API endpoint is covered by WIF. The coverage also holds when the endpoints are accessed through the SDKs or through Claude Code, so using either of those is compatible with WIF.

**Who does what after adoption?** The work splits between the user and the SDKs:

| Task | Handled by |
|---|---|
| Setting up issuers | The user, in the Claude Console |
| Setting up federation rules | The user, in the Claude Console |
| Token exchange | The SDKs |
| Token refresh | The SDKs |

An API account with one of the seven named providers matches what Anthropic lists for WIF, and its setup work is defining issuers and federation rules in the Claude Console.